What data, why, how long, who sees it, what could go wrong: these five questions are how one skill in the GitHub repository anthropics/claude-for-legal sums up a Privacy Impact Assessment. In its view the assessment is a discussion held with the product team and then captured in writing. The skill is `pia-generation`, part of the repository's privacy-legal plugin for in-house privacy counsel workflows.